**Does a slow tool need a special flag in its definition to run in the background?**

*I figured that Claude's async tools need some marker on the tool definition. What's the field called?*

Anthropic's async tool loop tutorial uses no such field. Its slow tool, `run_tests`, and its quick tool, `list_packages`, are both plain definitions with `name`, `description`, and `input_schema`. The loop runs the first in the background and answers the second right away. The wait tool goes last in the same list, shown here in Python for a Messages API loop on a model that supports async tools:

```python
tools = [
    {
        "name": "run_tests",
        "description": "Run the test suite of one package. A run takes minutes.",
        "input_schema": {
            "type": "object",
            "properties": {
                "package": {"type": "string", "description": "The name of the package"}
            },
            "required": ["package"],
        },
    },
    {
        "name": "list_packages",
        "description": "List the packages in the repository.",
        "input_schema": {"type": "object", "properties": {}},
    },
    {"type": "wait_20261101", "name": "wait", "max_wait_seconds": 600},
]
```